**Lecture notes: three questions that come before staff EFS**

Enterprise Frontier Safeguards (EFS) is a beta feature of Claude Platform. A business that offers it to customers can also apply it to the prompts of its own engineers and analysts. Staff usage lives in a separate *internal organization*, which is eligible under the same EFS terms. Three questions decide whether and how to proceed.

**1. Who uses Claude, and where?** The internal-organization path is for companies that offer EFS to their customers; they create or link an organization for staff. A company that doesn't serve Claude to customers follows the standard EFS setup on Claude Platform. When customers' traffic runs on another platform, the starting point is EFS availability.

**2. Who holds the admin roles?** Linking takes an admin of the organization that carries customer traffic and of every organization linked to it. Customers having EFS already does not waive this step. Someone who administers only the internal organization asks an admin of both to make the link. After that, the internal-only admin can set up EFS in the Claude Console.

**3. Does the organization process protected health information (PHI)?** On Claude Platform, accepting the terms opens EFS only to organizations that don't. Holding a Business Associate Agreement (BAA) with Anthropic leaves that rule unchanged. The HIPAA readiness setting matters too: once on, it can't be turned off, and the organization can't get EFS. Leave it off for the internal organization.

*Check your understanding:* an analytics lead administers only the staff organization, and customers already have EFS. What is the lead's first move? Asking an admin of both organizations to link it.